Starting 2027-02-05, the ECDSA key `1dff5fe4` is no longer alone in signing checkpoints (the signed statements covering all entries so far) of the beta Access Transparency transparency log. A second key signs next to it, using ML-DSA-65. A verifier that meets this key can recognize it by the SHA-256 fingerprint `acf4766bb0f726acbfadbd97c1234eaafdc2ff8442dbc7e56f4b8ac8528d336a` and the algorithm value `ml_dsa_65`. Its key hash, the 4-byte selector at the start of a decoded signature line, is `acf4766b`.